**I'm new to the Claude Skills API and I'd like to pull down what's inside one of my skill versions. Is there a way to download it, and what format would I get?**

There is, and the download arrives as a zip archive. The Claude platform's beta Skills API has an operation called Download Skill Version Content, described as "Download a skill version's content as a zip archive." The request looks like this:

```
GET /v1/skills/{skill_id}/versions/{version}/content
```

Fill in `{skill_id}` for the skill and `{version}` for the version you want, and keep the trailing `/content` segment. Without that segment, the `GET` request matches a separate operation, Get Skill Version.